**Decision guide: Claude Code on Amazon Bedrock or on Claude Platform on AWS**

AWS customers can run Claude Code in two ways. With Amazon Bedrock you use Claude models from the Bedrock catalog and set `CLAUDE_CODE_USE_BEDROCK`. With Claude Platform on AWS you buy Claude through AWS Marketplace, call the Anthropic API, and set `CLAUDE_CODE_USE_ANTHROPIC_AWS`.

Both routes lack every feature that requires a Claude subscription, as well as fast mode, Channels, the analytics dashboard, server-managed settings, and the `/design-sync` and `/import` commands. The remaining differences settle the choice.

**Do you need web search?** Pick Claude Platform on AWS. Bedrock has no web search, and its substitute is the WebFetch tool given a specific URL.

**Do you need the Advisor?** Claude Platform on AWS has it in Claude Code v2.1.300 or later, and Bedrock does not have it at all. The Advisor is deprecated and turns off starting in January 2027.

**Do you need GitHub Actions?** Pick Bedrock, since Claude Platform on AWS does not support it. This matters because cloud sessions require a Claude subscription and a CI system is the alternative. Bedrock users can choose GitHub Actions or GitLab CI/CD, whereas Claude Platform on AWS users have GitLab CI/CD.

**Do you want Claude Code Desktop?** Support is partial on both routes and goes through Claude Desktop on 3P, which runs the Code tab on supported cloud providers. Claude Platform on AWS requires Claude Desktop v19.9903.0 or later for this.